**What an operations team takes on by hosting the agent's container**

Starting and stopping containers, locking them down and wiring their network are tasks that Anthropic performs for a Claude Managed Agents (beta) environment of type `cloud`. A team that wants bash, file operations and code to run on its own infrastructure accepts all three. Its containers should drop capabilities, mount the root filesystem read-only and avoid running as root. The choice that shifts this work to the developer is setting the environment's `config.type` to `self_hosted`.